**Q: Before I spend time on this: how do I tell whether preserved thinking applies to my deployment at all?**

Pin down two things, the model and the platform. The check, which matches each replayed `thinking` block against the conversation that produced it, applies only to models with preserved thinking: today Claude Fable 5.2, Claude Mythos 5.2, Claude Fable 5.1, Claude Mythos 5.1, Opus 5.5 and later, Sonnet 5.5 and later, and Claude Haiku 5.5. The platform is one of the Claude API, Claude Platform on AWS, Amazon Bedrock, Google Cloud Vertex AI or Microsoft Foundry. Those that offer the related betas use identical beta names but accept them differently, so confirm availability and how to pass the beta in that platform's own documentation instead of assuming.